**Which endpoints fall under the Managed Agents data-handling terms?**

*Reading up on Claude Managed Agents. What is its ZDR and HIPAA status, and does it cover only the session calls?*

The terms apply to three endpoints: `/v1/agents`, `/v1/sessions`, and `/v1/environments`.

Managed Agents, which is in beta, is not eligible for HIPAA. That status applies to all of its sub-features, including event deltas, the live previews of response text.

It is also not eligible for zero data retention (ZDR), with one exception: self-hosted Managed Agents under Legacy ZDR. Sessions are stateful resources, and their transcripts persist until you delete them.